While tidying a C# golf-course booking app, a developer renames the function Claude uses for conditions and notices the old label, `get_weather`, written in two spots within one object. She suspects a copy-paste leftover and considers deleting one.

The repetition is part of the usual pattern for the C# SDK's tool runner, a beta helper that runs tools when Claude calls them. A tool is a `BetaRunnableTool` with a `Name`, a `Definition` and a `Run` delegate. The `Definition` is a `BetaTool`, which has a `Name` of its own beside `Description` and `InputSchema`. Both hold the same value:

```csharp
var getWeatherTool = new BetaRunnableTool
{
    Name = "get_weather",
    Definition = new BetaTool
    {
        Name = "get_weather",
        Description = "Get the current weather in a given location.",
        InputSchema = weatherSchema,
    },
    Run = (toolUse, _) =>
        Task.FromResult<BetaToolResultBlockParamContent>("20°C, sunny"),
};
```

Here `weatherSchema` is her `InputSchema` object. To follow the pattern, her rename changes both lines.